The brewmaster at a craft brewery exports fermentation readings to `data.csv`, and the brewery's Java service has been pasting the rows into a prompt so that a Claude agent can look for stalled batches. Claude Managed Agents lets the agent work with the file itself. A session is one run of an existing agent, and giving it a local file takes two steps in the Anthropic Java SDK, both under `client.beta()`.

First, upload the file by passing a `java.nio.file.Path` to `FileUploadParams`. Second, take the returned `file.id()` and reference it in a `BetaManagedAgentsFileResourceParams`, the object that describes a file resource on the session.

```java
var dataCsv = Path.of("data.csv");
var file = client.beta().files().upload(FileUploadParams.builder()
    .file(dataCsv)
    .build());

var readings = BetaManagedAgentsFileResourceParams.builder()
    .fileId(file.id())
    .mountPath("/data.csv")
    .build();
```

The brewery's code then passes `readings` to `.addResource(...)` on the `SessionCreateParams` builder when it creates the session.